**`agent-memory-2026-07-22`**

`agent-memory-2026-07-22` is the `anthropic-beta` header value used in the documented curl call for the Claude API's beta Update a Memory endpoint. The call also sends `anthropic-version: 2026-10-21`, a JSON content type and the API key as a bearer token. An optional `anthropic-workspace-id` header is accepted too.

```bash
curl https://api.anthropic.com/v1/memory_stores/$MEMORY_STORE_ID/memories/$MEMORY_ID \
    -H 'Content-Type: application/json' \
    -H 'anthropic-version: 2026-10-21' \
    -H 'anthropic-beta: agent-memory-2026-07-22' \
    -H "Authorization: Bearer $ANTHROPIC_API_KEY" \
    -d '{}'
```